Mei runs a small product team and has three chores waiting: a pile of research nobody has condensed, a weekly update owed to her director, and a forecast that lags behind newly arrived PDFs. She isn't sure how to phrase any of them for Claude.

All three match typical Claude Cowork tasks, where the request names the result. After setting a working folder with Work in a folder in the chat bar, she can write:

- Turn the research in this folder into a one-page brief.
- Write a status summary from last week's Slack and Linear activity.
- Update the forecast model with the figures from these PDFs.

Cowork reads from her folders and the services she connects, so the status summary draws on Slack and Linear once connected. For files on her computer, she uses the Claude desktop app.